`ImageBlockParam` is the content block that carries an image to Claude in the Anthropic C# SDK. Its `Source` property accepts one of three types, depending on where the image is. `Base64ImageSource` holds the image inline as base64 data, `UrlImageSource` points to an image URL, and `FileImageSource` refers to the image by a Files API id. The block goes in a user message's `List<ContentBlockParam>`.